**Our agent loop on Claude Sonnet 5.5 appends a reminder after each tool result. Since we never delete them, I assume that's the recommended pattern?**

Keeping sent reminders in place is correct, but the frequency is wrong for this model. On Claude Sonnet 5.5, a reminder should not follow every tool result.

That applies to both append-only forms used with preserved thinking on the Claude API, where replayed `thinking` blocks are verified against unchanged history. The first form is the beta turn-scoped system message, set with `clear_at: "next_user_message"`. The second is a plain text block placed after the `tool_result` blocks. Swapping one for the other doesn't lift the restriction. Change when you add new reminders, and leave the already-sent ones alone, because removing them is a history edit.